Turning an ordinary Python chat call into one whose old context the Claude API summarizes automatically takes three changes: call the beta namespace, pass a beta flag, and add a context-management edit.

```python
import anthropic

client = anthropic.Anthropic()
messages = [{"role": "user", "content": "Help me build a Python web scraper"}]

response = client.beta.messages.create(
    model="claude-opus-5-6",
    max_tokens=16000,
    betas=["compact-2026-01-12"],
    context_management={"edits": [{"type": "compact_20260112"}]},
    messages=messages,
)
messages.append({"role": "assistant", "content": response.content})
```

The flag writes its date with hyphens (`compact-2026-01-12`), while the edit type uses an underscore and a run-together date (`compact_20260112`). Together they switch on compaction, a beta available for Opus 4.6+, Sonnet 4.6+ and Fable / Mythos 5/5.1/5.2.